A revised forecast should show both what moved and why it moved. For revenue, EBITDA and earnings per share, old and new estimates are placed side by side with the change, covering the current fiscal year and the next one. Key assumption changes, namely the revenue growth rate and the margin assumption, are written as old → new along with a reason, and new items like restructuring charges or one-time gains are named. Claude receives these instructions in the Revise Forward Estimates step of the model-update skill, part of Anthropic's anthropics/financial-services repository.